**Settings file changes in Claude Code 1.0.90**

Settings file changes began taking effect immediately in Claude Code 1.0.90, released on August 25, 2025. No restart was required for them to apply. A user who edited a settings file while Claude Code was running could continue working, and the edited values applied at once without quitting and relaunching the program.